An event planner has watched her developer brother hand whole programming jobs to Claude Code and get working results back. Her own days are full of vendor lists, schedules and budget sheets, and she wants that kind of help with work that involves no code.

Claude Cowork is the product that fits. It is a mode of Claude inside the Claude desktop app where Claude works on tasks alongside the user. Anthropic's introductory video bills it as "Claude Code for the rest of your work." Cowork is a different way of working with Claude, not a smarter chatbot. In the desktop app, she points Cowork at a folder on her computer, connects the apps that hold her work and describes what she wants done. Claude makes a plan, works through the steps and saves the deliverable to that folder.